**Q: For the Zoom MCP server, I assumed our team would share one account-wide credential. Is that how the Zoom plugin sets it up?**

No. The documented path is per user. The OAuth setup guide in the zoom-mcp skill of the partner-built Zoom plugin, part of Anthropic's knowledge-work-plugins repository, describes a Zoom **General app** that uses **user-level OAuth**. Under that model, each person authorizes the app with their own Zoom account. The authorization yields a bearer token, the access token that results from that user's approval, and the plugin's bundled connector passes it along. That connector is defined in the plugin's `.mcp.json` file.